**Q: We're a small legal ops team and we're hoping to clone claude-for-legal, deploy a managed-agent template, and have it running by lunch. It should work as is, right?**

It won't, and Anthropic says so directly. The managed-agent templates in the anthropics/claude-for-legal repository are described as "cookbooks, not products." They are starting points that you adapt to your own environment: your document management system, your contract repository, your Slack workspace, your notification routing and your review cadence. In the repository's words, "They will not work out of the box without that adaptation, and they are not supposed to." Budget time for that adaptation work before you expect a template to run.